**Printing only Claude's text replies (Python Agent SDK)**

When the goal is to show Claude's words rather than every message object, a Python Agent SDK program filters twice while reading from `ClaudeSDKClient.receive_response()`. First it keeps only assistant messages, then it walks through `message.content` and prints `block.text` for the text blocks. The two classes behind these checks are `AssistantMessage` and `TextBlock`, both available from the `claude_agent_sdk` module.

```python
from claude_agent_sdk import AssistantMessage, TextBlock


async def print_reply(client):
    async for message in client.receive_response():
        if isinstance(message, AssistantMessage):
            for block in message.content:
                if isinstance(block, TextBlock):
                    print(block.text)
```